`chat_cowork_unified_metrics` is an optional object on rows of the Claude API's Get Skill Usage response (`GET /v1/organizations/analytics/skills`, Claude Enterprise plan, `read:analytics` scope). It reports skill use recorded while members had Chat and Cowork unified turned on, which means Cowork's features inside claude.ai chat. The object splits into `chat` conversations and Cowork `sessions`. Where Chat and Cowork unified is not available, the response omits it.

```json
"chat_cowork_unified_metrics": {
  "chat": { "distinct_conversation_skill_used_count": 0 },
  "sessions": { "distinct_session_skill_used_count": 0 }
}
```